**On other dashboards I can hit a "reveal" button to see a key again. Where is that in the Claude Console?**

You can't view it a second time: the Claude Console shows a Developer API key in full only once, when you create it. That key is the secret your code uses to call the Claude API, so copy it while it's on screen and store it somewhere safe, such as a secrets manager. If it's already gone and you have no copy, create a new key on the API keys page at `platform.claude.com/keys/api-keys`. Then set the new value in your shell:

```bash
export ANTHROPIC_API_KEY="sk-ant-..."
```